**`OTEL_METRICS_EXPORTER` and `CLAUDE_CODE_ENABLE_TELEMETRY` on a self-hosted runner**

`OTEL_METRICS_EXPORTER=prometheus`, set on the runner host, and `CLAUDE_CODE_ENABLE_TELEMETRY=1`, set in the session's environment, turn on metric pass-through for a Claude Code self-hosted runner at `--capacity` above one. The session variable can come from your wrapper script or from the runner's own environment, which sessions inherit. Each session's child process then has its counter and gauge instruments re-exposed on the runner's `/metrics` endpoint beside the runner's series. Histograms don't pass through, and a child metric whose name would collide with the runner's own prefix is dropped. Self-hosted environments are in public beta on Team and Enterprise plans.